# Timeline: the life of one streamed tool call on the Claude API

Claude requests a tool by producing a `tool_use` content block whose `input` field holds the arguments. With streaming enabled on the Messages API, that field is built up over several moments.

**The block opens, then the stream may go quiet.** By default, the API holds back every key and value of `input` until it is complete. While the model is generating a value, a gap between events is expected.

**A burst of fragments arrives.** Once a key and its value are finished, the API sends them as multiple `content_block_delta` events of chunked JSON:

```sse
event: content_block_delta
data: {"type": "content_block_delta","index": 1,"delta": {"type": "input_json_delta","partial_json": "{\"location\": \"San Fra"}}}
```

The `partial_json` value is an unfinished JSON string, a format that allows maximum granularity. It differs in kind from the end result, since the final `tool_use.input` is always an object.

**Early access is optional.** The streaming helpers in the Python and TypeScript SDKs expose the parsed `input` as it grows. A library such as Pydantic can also parse partial JSON.

**The block usually closes.** On `content_block_stop`, the joined strings can be parsed as JSON. One exception applies to requests that enable Resumable Messages (beta): a stop event with `incomplete: true` marks a block whose tool input should not be parsed.

**Two variations break this rhythm.** A strict tool call might deliver its whole input at once, at the end of the call. A `tool_use` block can also remain open and never receive `content_block_stop`, in which case no further block comes after it.

**The tool runs last.** Execute the call only when the stop reason, delivered in `message_delta`, is `tool_use`.